If your application defers a slow tool's result on the Claude Messages API, you are the one who executes the work, remembers which calls are still open, waits for them, and delivers each result once it's done. The API won't list running calls for you, won't time them out, and won't keep a connection alive during the wait; it infers a call's state solely from the conversation you send. This division of labor is how async tools operate on supported models like Claude Haiku 5.5.